Halfway through a data cleanup task, Claude stopped and told Wen, an analyst, that it could not go on because a command had been blocked. Wen had been handling such moments by copying the command into a second terminal, running it by hand and pasting the output back.

Wen runs Claude Code in auto mode, a permissions mode that can block an action. Version 2.1.347 (December 14, 2026) added a prompt to allow an action that auto mode blocked, shown when Claude stops without that action. For a command in the terminal, two shortcuts answer it:

- `ctrl+x y` always allows the command.
- `ctrl+x o` allows it once.

Wen can press `ctrl+x o` for a one-off cleanup step and keep `ctrl+x y` for a command that she is content to permit every time.